**Q: I did three Claude Academy courses on my personal Claude account before my employer set us up. Is there any way to shift them over to the organization, or is that work stuck?**

It depends on the email address. If your personal Claude account uses the same email address as your company sign-in, you can move the courses yourself. Sign in with your organization first, then move them from the Your learning page in Claude Academy or from the course's own page.

If the two accounts use different email addresses, the move isn't possible: Claude Academy can't transfer courses between Claude accounts with different emails. In that case the enrollments and progress stay on the personal account.